**Define the assistant once, run it many times**

Every night, Kenji's script at a weather-data nonprofit needs a helper that counts the lines in incoming sensor logs. His first sketch rebuilds the helper's model choice, instructions and tools on each run, and he suspects this repetition is unnecessary.

He is right if he uses a managed agent on Claude Platform, an agent loop hosted on Anthropic's infrastructure. The agent is the persona (model, system prompt and toolset), and it is reusable. In the Python SDK he creates it like this:

```python
import anthropic

client = anthropic.Anthropic()

agent = client.beta.agents.create(
    name="Line Counter",
    model="claude-opus-5",
    system="You are a helpful agent that completes small file tasks.",
    tools=[
        {"type": "agent_toolset_20260401", "default_config": {"enabled": True}}
    ],
)
```

The `tools` entry turns on Anthropic's bundled file, bash and web tools. Kenji makes this call once, then passes `agent.id` to each night's new session, a session being a single run of the agent.